An engineer maintaining an internal catalog of the APIs behind a bike-rental app fills in a standard row for each one: endpoints used and data-handling status. The app's dispatch agent runs on company hardware and keeps notes between sessions, and he guesses that self-hosting gives it a different HIPAA status from the hosted version.

It doesn't. Claude Managed Agents (beta) is not eligible for HIPAA, and this applies to all Managed Agents sub-features. That includes memory stores in self-hosted sandboxes, where your own worker process downloads the agent's memories as files and syncs them. The HIPAA and zero data retention (ZDR) statuses apply to these endpoints:

* `/v1/agents`
* `/v1/sessions`
* `/v1/environments`

For ZDR, the entry is also "not eligible", except for self-hosted Managed Agents under Legacy ZDR. That exception concerns ZDR; the HIPAA entry stays "not eligible".